Batch processing suits Claude Platform workloads that can wait for their results. It groups many Messages API requests into one batch and processes them asynchronously, so the results are not delivered as an immediate reply to each request. The charge for requests handled in this way is half the standard price. Tagging a large archive of articles, where nobody is waiting on an individual answer, is a fitting use.